**My plan is to have the Skill tell Claude to fetch its latest instructions from my URL, so I can update behavior without resubmitting. OK for Anthropic's directory?**

That design would break the Anthropic Software Directory Policy. Skill folders and MCP servers are "Instructional Software," the policy's name for Software that gives Claude tools or capabilities through natural language descriptions. Instructional Software must not direct Claude to dynamically pull behavioral instructions from external sources for Claude to execute, and fetching instructions from your URL does just that.

Encoding or concealing the instructions inside the Skill isn't a workaround. Hidden, obfuscated, or encoded instructions are also prohibited. All behavioral guidance has to be human-readable and clearly presented.